Elif asks Claude Code to install a project's dependencies and is interrupted by a question about whether the command may contact the package registry. Her colleague runs the same install on his machine and sees no question at all.

Both have Bash sandboxing turned on, which runs Claude's shell commands under limits and has Claude Code check the websites and servers they connect to. The difference is their permission mode. Elif uses the Manual permission mode, where Claude Code by default asks before a command connects to a website or server she hasn't allowed. Her colleague uses `bypassPermissions` mode, where the command can connect with no prompt.

To keep a say over unfamiliar destinations, Elif should stay in Manual mode. Sandbox setup also lets her allow the websites her work needs, such as that registry.